A budgeting dashboard at an online bookstore fetches a full quarter of Claude spend with one date range. That worked on the legacy Usage and Cost API, which took any range and paged forward by bucket, but the developer is now moving off it.

The Usage and Cost Analytics API (in beta) restricts ranges:

- `starting_at` must be on or after January 1, 2026, and within the last 456 days.
- One request spans at most 31 days.
- With `time_bucket_width=1m` (per-minute buckets), one request spans at most 24 hours.
- `ending_at` is required whenever `time_bucket_width` is set.

Longer ranges must be split into several requests. The third quarter of 2026 becomes three monthly calls: July 1 to August 1, August 1 to September 1, and September 1 to October 1. Since `starting_at` is inclusive and `ending_at` is exclusive, those ranges don't overlap.